DealCentre AI is described in its Claude marketplace listing as the AI-enabled dealmaking platform of Intralinks. The listing names three kinds of work it is used for: due diligence in M&A (mergers and acquisitions), divestitures, and other secure financial transactions. The Intralinks DealCentre AI MCP server on the Claude marketplace is the connector that brings this platform's deals to Claude.